**Why Reveal Tunnel Token uses POST**

Reveal Tunnel Token, in the Claude API's Tunnels API, uses the POST method: `POST /v1/tunnels/{tunnel_id}/reveal_token`. The endpoint reads out a value, yet it is exposed as POST so that the connector token does not appear in intermediary access logs. That token runs the tunnel and is to be treated as a credential. The Tunnels API is in research preview, requires the header `anthropic-beta: mcp-tunnels-2026-06-22`, and may change without a deprecation period.